**Is `predefined_agents` only for subagents? And can an agent list itself there?**

In Claude Managed Agents (beta), both `workflows` and `subagents` accept `predefined_agents` when they are enabled in a `multiagent_20261001` config. The list is optional and holds up to 20 entries. Three entry forms are valid: a plain agent ID string, an object `{type: "agent", id, version?}` whose `version` is optional, and `{type: "self"}`, which is how the agent lists itself.

```json
"multiagent": {
  "type": "multiagent_20261001",
  "workflows": {
    "type": "enabled",
    "predefined_agents": [
      { "type": "self" },
      "agent_abc123",
      { "type": "agent", "id": "agent_def456", "version": 4 }
    ]
  }
}
```

The forms can be mixed in one list, as shown. This block is sent in the CreateAgent body with the `anthropic-beta: managed-agents-2026-04-01` header.